A wedding-planning app keeps an internal runbook titled "wipe the root cert and rerun the installer," copied from a sister team. A new hire is about to follow it for the link that lets Claude query vendor availability, then notices `caSecret` in `values.yaml`.

She should stop there. For a Claude Enterprise MCP tunnel, deleting the stored certificate authority (CA) and rerunning setup is the procedure "Replace the CA that setup created," and it is valid only when no certificate was supplied at deployment. Helm values that set `caSecret` call for "Replace your own CA," and values that set `serverCertSecret` call for "Replace the CA of your server certificate." Deleting the stored CA can't be undone.

Where the delete-and-rerun procedure does apply, the commands run in the cluster or, on Docker Compose, on the first host.